**Q: I already put `cleanupPeriodDays` in Claude Code's managed settings for our computers. We use server-managed settings too, but the first one covers Cowork cleanup, right?**

Don't count on it. When Claude Desktop runs its check for inactive Cowork (local mode) tasks to delete under the HIPAA configuration, it reads server-managed settings, and it uses one managed source at a time. If your organization uses server-managed settings, have an Owner set `cleanupPeriodDays` there too.

`cleanupPeriodDays` is the number of days a computer may keep an inactive Cowork task, and it must be a whole number of 1 or more. Without a managed value, Claude Desktop uses the value in the member's `~/.claude/settings.json`, or 30 days.